Gwen maintains a photo-archive service whose authorization server accepts only clients that her team creates by hand. She wants to give Claude one such client and still have each photographer approve access personally.

Anthropic-held client credentials, the `oauth_anthropic_creds` authentication type for Claude connectors, fit this setup. Gwen creates an OAuth client for Claude in her own authorization server, then enters its client ID and secret in the developer portal when she submits her remote MCP server.

Anthropic uses those credentials only for token exchange on behalf of consenting users. Photographers still see the service's standard OAuth consent screen when they connect. A machine-to-machine `client_credentials` grant, which issues a token with no user, isn't supported. The type also can't be combined with a URL pattern, where each customer enters their own URL, and Claude Code doesn't use this client.